`identity_token_provider` is the Anthropic Python SDK option that supplies the identity token, such as a Microsoft Entra token, for Workload Identity Federation with the Claude API. Once it is set, the SDK handles the exchange and refresh loop. The other SDKs spell the option differently:

- TypeScript: `identityTokenProvider`
- PHP: `identityProvider`
- C#: `IdentityTokenProvider`
- Go: `option.WithFederationTokenProvider()`
- Java: `IdentityTokenConfig`
- Rust: `.identity_token()`